**A conversation between two developers about one config entry**

Priya was setting up an agent in Claude Managed Agents (beta header `managed-agents-2026-04-01`) and showed Marco this Python entry from the `configs` list of her agent toolset, where each built-in tool is configured:

```python
{
    "name": "web_fetch",
    "allowed_domains": ["example.com"],
    "blocked_domains": ["ads.example.com"],
}
```

**Priya:** The create call returns a 400 `invalid_request_error`.

**Marco:** The message should include `Only one of allowed_domains or blocked_domains may be set.` One entry takes one list. `allowed_domains` gives the only hosts the tool can reach, and `blocked_domains` gives hosts it cannot reach.

**Priya:** Then I'll keep the blocklist and set `allowed_domains` to `[]`.

**Marco:** That is invalid too. Empty lists are rejected with a 400, and the message for yours includes `allowed_domains: Empty list of domains is ambiguous. Provide at least one domain or null.` When you want no restriction, leave the field out or send `null`.

**Priya:** Fine, I'll delete the field. What else can this entry hold?

**Marco:** Both web tools accept `enabled`, `permission_policy` and a domain list. Beyond those, `max_content_tokens` belongs to `web_fetch` alone, and `user_location` belongs to `web_search` alone.

**Priya:** And when the agent tries to fetch something on `ads.example.com`?

**Marco:** The agent gets an error result. In the session you see an `agent.tool_result` event with `is_error: true`, and its content names the code `url_not_allowed`.

**Priya:** Would `web_search` report the same error if I put a blocklist on it?

**Marco:** No, it behaves differently. Results that its domain list does not allow are omitted from what it returns.